**Briefing: Enterprise Admin Console beta for Claude Desktop on third-party clouds**

On September 8, 2026, Anthropic announced that admins of Claude Desktop on third-party clouds can manage the app from the Enterprise Admin Console. The console is a web console, it was released in beta, and using it is optional. Anthropic's changelog entry lists the surface as Desktop, the department as IT and admins, and the account type as API.

**What changed.** With the beta console, an admin can manage Claude Desktop on a third-party cloud without pushing an MDM (mobile device management) profile and without running a bootstrap server.

**What admins control there.** Five kinds of settings are set in the console:

- the inference method
- MCP (Model Context Protocol) servers
- plugins
- users
- role-based access

**What did not change.** The console does not retire the other management methods. Anthropic states that MDM profiles and bootstrap servers still work, so an organization that already manages Claude Desktop through one of them is not required to move to the console.

**Status to keep in mind.** The feature was labeled beta when it was announced on September 8, 2026, and it applies to Claude Desktop deployments that run on third-party clouds.